**`sudo npm install -g` and Claude Code**

`sudo npm install -g` runs a global npm install with elevated privileges, and it should never be used for Claude Code. It can lead to permission issues and security risks. It also interferes with updates: Claude Code runs npm without `sudo` when it updates itself, so an installation that needs `sudo` can't update automatically. Install as your normal user:

```bash
npm install -g @anthropic-ai/claude-code@latest
```

If that produces permission errors, use Claude Code's troubleshooting guidance for permission errors rather than adding `sudo`.